**Naturally high mitochondrial content in neurons and cardiomyocytes**

Neurons and cardiomyocytes are examples of cells whose mitochondrial content is naturally higher, and some tissues share that trait. Since mitochondrial content is one of the metrics used to filter cells in single-cell RNA-seq quality control, the analysis should take factors specific to the dataset into account. That is the position of the best practices in single-cell-rna-qc, a skill that ships with the bio-research plugin in Anthropic's knowledge-work-plugins repository on GitHub.